`compaction` entries in `usage.iterations` of the Claude beta Messages API are counted apart from the request's headline figures. The tokens in such an entry are not included in the top-level `usage` fields. A `compaction` entry records the token usage of the compaction operation, which is the server-side request that summarizes the context being closed, and that usage is visible in the per-iteration breakdown.